**Q: I run budget planning for our marketing team and I'm new to using Claude with Lifesight. What tools does the connector have for my side of things?**

The Lifesight connector for Claude includes these budget-planning tools:

- `get_current_budget_allocation`
- `compare_budget_scenarios`
- `start_budget_optimisation`
- `get_budget_optimisation`
- `save_budget_plan`
- `get_saved_plans`
- `request_plan_promotion`
- `get_approval_status`

Two of the names spell "optimisation" with an s. Keep two limits in mind. Making a plan the workspace default needs separate human approval inside Lifesight, and comparing scenarios, creating scratch optimizations or saving plans does not transfer money, make payments or alter spending on advertising platforms.